Three fast tests can be run on a Zoom Video SDK app in Unity. A token should be issued and a join completed once, from end to end. Publishing and subscribing to audio and video should finish with the callbacks that are expected. A leave followed by a rejoin should leak no listener or stream state. The partner-built Zoom plugin for Claude names these the quick probes in its Video SDK Unity 5-Minute Preflight Runbook.